**Q: My endpoint answers Zoom's URL validation with `{ "success": true }`. That should be enough to pass, shouldn't it?**

It isn't. The Zoom plugin's Team Chat troubleshooting guide, in Anthropic's knowledge-work-plugins repository, shows `{ "success": true }` as its example of a wrong reply, and says webhook URL validation fails when the response format is incorrect. The endpoint must return a JSON object with two fields: `plainToken`, and `encryptedToken`, which holds an HMAC-SHA256 hash. The guide's correct response, with placeholder values, is:

```javascript
{
  "plainToken": "xyz123",
  "encryptedToken": "hmac_sha256_hash"
}
```